**Q: Claude Code in the terminal is encrypted with our key on Claude Enterprise, so putting a proxy in front of it changes nothing. Correct?**

One thing does change. Customer-managed encryption keys (CMEK) cover Claude Code on the CLI, including message content. But when Claude Code connects through an LLM gateway or proxy, meaning a custom `ANTHROPIC_BASE_URL` is set, CMEK does not apply to Claude Code's operational telemetry. Your key doesn't protect that data.

You can stop the telemetry by setting the `DISABLE_TELEMETRY` environment variable to `1` in the environment where Claude Code runs:

```bash
export DISABLE_TELEMETRY=1
```

The Claude Code documentation describes this variable under Telemetry services.